**The 0.50, 0.01 and 25 thresholds in the Xero month-end close: are those US dollars that need converting?**

They are not fixed in US dollars. On the Xero path of the month-end-prep skill, in Anthropic's Small Business plugin, all three thresholds are expressed in the organisation's base currency. For an organisation whose base currency is AUD, they are AUD amounts. The 0.01 figure shows up in duplicate detection, where one of the four conditions for flagging two documents is that their `total` values match within 0.01 in the business currency. Claude gets the base currency from the business context, or from `get_organisation_info` at the start of the close if the context lacks it.